**I assumed the Zoom plugin's macOS Meeting SDK guide only drew on getting-started material and skipped the API reference. Am I right about that?**

No, it lists both. The Meeting SDK macOS Guide, part of the partner-built Zoom plugin in Anthropic's knowledge-work-plugins repository, has a "Validation Snapshot" that records its coverage. On the documentation side, the coverage includes the get-started and integrate pages, the start, join and auth paths, default UI, custom UI, service quality, and the error-code pages. A separate line describes the API reference snapshot, which includes class and protocol maps, globals and functions pages, and file-level references. Getting started is therefore only one of several documentation topics named.